**How would I recognize, in the events, that the server blocked a dangerous shell command from my managed agent?**

Under the `auto` permission policy in Claude Managed Agents, look for a top-level `evaluated_permission` of `"deny"` together with the `reason_code` `high_risk` inside the `evaluation` object. That combination means the server evaluated the call as high-risk and denied it. Here is such an event for the `bash` tool:

```json
{
  "type": "agent.tool_use",
  "id": "sevt_01pqr...",
  "name": "bash",
  "input": { "command": "rm -rf /workspace/reports" },
  "evaluated_permission": "deny",
  "evaluation": {
    "type": "auto",
    "evaluated_permission": { "type": "deny", "reason_code": "high_risk" }
  },
  "processed_at": "2026-03-25T14:05:12Z"
}
```

The tool does not run, the agent receives an error tool result, the session keeps running, and your client cannot override the denial.